A conglomerate's central analytics team wants one chart of Claude course uptake across its subsidiaries. The developer's request returns 404, and an hour of checking the URL for typos finds nothing.

The Admin API endpoint `GET /v1/organizations/academy/enrollments`, which lists Claude Academy enrollments, returns an identical 404 for two causes, so both need checking.

The first cause is a key that is for a parent organization. The solution is to use a key created in claude.ai in the organization whose enrollments are wanted, so the team would use the relevant organization's own key for each request.

The second cause is that the organization has HIPAA readiness enabled. This has no solution, because the endpoint isn't available to that organization. Since the responses look the same, the developer has to confirm where the key was created and whether HIPAA readiness is enabled.